**Q: ZDR and HIPAA, yes or no, for letting Claude run my tools from its own code?**

No on both. That feature is programmatic tool calling, where Claude writes code that calls your tools inside a code execution container. It is not eligible for HIPAA, and it is not eligible for zero data retention (ZDR). The two statuses attach to the same kind of request: a call to `/v1/messages` that uses the `code_execution` tool. Programmatic tool calling needs that tool at version `code_execution_20260120` or later, so every request that uses the feature falls under both statuses. The ZDR status comes with a stated reason: the feature is built on code execution containers, and their data is retained for up to 30 days.